Finding people to interview and writing to each of them is operational work that a founder can automate. The input is a target profile, a description of likely interviewees by job title, company type and seniority level. Two outputs follow: a structured prospect list carrying LinkedIn profiles and verified contact information, and then outreach emails drafted at scale, each fitted to the recipient's role and context. Anthropic's Founder's Playbook says the tool that can do this research, compilation and drafting is Claude Cowork.